The finance director of a mid-sized city had a council meeting coming up, and a member had asked how the city's own bonds were changing hands among investors. She had seen a bond data plugin that mentioned corporate debt and was unsure whether it reached local government debt as well.

It does. The ICE Data Services plugin, listed in the Claude marketplace, queries municipal bond trades reported to MSRB RTRS. These trades have their own reporting destination: corporate, agency and securitized trades in the plugin come from reports to FINRA TRACE, while municipal trades come from reports to MSRB RTRS. Her city's bonds are municipal, so RTRS is the side that matters for her. She can select "Add to Claude" on the ICE Data Services listing to get the plugin, whose tools include `ids_query_trades`.